**With a self-hosted sandbox, which part of a Managed Agent do I actually run?**

If I choose `config: {type: "self_hosted"}` for my Claude Managed Agents (beta) environment, am I taking over the whole agent, orchestration included? And how does work reach my machine?

**Answer:** You take over tool execution only. The agent loop stays on Anthropic's side, so you are not hosting it. What moves to your infrastructure is the sandbox: `bash` commands, file operations and code all execute in a container that you control.

The link between the two sides is an outbound-polling worker. The worker polls outward from your infrastructure for work, and the tool calls are carried out in your container. In a `type: "cloud"` environment, by contrast, the containers also run in Anthropic's infrastructure.